Sandboxed orchestration scripts are a typical addition when Claude's orchestration mode example is grown into a production harness. The model emits a short orchestration program, which can contain branching, loops, and reduce steps, and the harness runs it inside an isolated interpreter. In the example itself, the Workflow tool, which fans work out to parallel subagents, accepts only a flat list of subtask strings.